**I set `strict` on my function definitions in the OpenAI SDK and pointed it at Claude. That guarantees the tool arguments match my schema, right?**

It does not. Claude's OpenAI SDK compatibility layer ignores the `strict` parameter for function calling. The JSON that comes back in a tool call therefore carries no guarantee of conforming to the schema you supplied, whatever value you gave `strict`. Code that relies on `strict` for well-formed arguments is relying on a setting that has no effect here. When you need the schema enforced, call the native Claude API and use its structured outputs feature.